**Getting a plugin version's record or its content**

The content of a plugin version is fetched from GET /v1/organizations/plugins/{plugin_id}/versions/{version}/content and arrives as a `BinaryAPIResponse`. The same path without `/content` returns the version itself as a `BetaPluginVersion` object. For either request, the Anthropic Python SDK expects the version as the positional argument and the plugin ID as a keyword-only argument. On `client.beta.organization.plugins.versions`, the beta method for the content is `download` and the one for the object is `retrieve`.

```python
# client: an SDK client; each dict: request parameters
content = client.beta.organization.plugins.versions.download(
    version, plugin_id=plugin_id, **download_params
)
record = client.beta.organization.plugins.versions.retrieve(
    version, plugin_id=plugin_id, **retrieve_params
)
```